**We carry three product lines and I want our Claude chatbot to talk about those three only. How would I word that instruction?**

Anthropic's Acme Insurance support example, written in Python, does it with the first two rules of its `ADDITIONAL_GUARDRAILS` string, the list of dos and don'ts included in the prompt:

```text
1. Only provide information about insurance types listed in our offerings.
2. If asked about an insurance type we don't offer, politely state
that we don't provide that service.
```

Rule 1 sets the boundary at the company's catalog. Rule 2 tells Claude what to say when a customer asks for something outside it. The catalog itself appears earlier in the prompt, in the static company context: car insurance, electric car insurance, and two-wheeler insurance. For your bot, list your three lines there and adapt the wording of both rules.